Reviewing a draft stock report, a supervising analyst wants a quick way to spot places where work was described instead of done. The initiating-coverage skill in Anthropic's financial-services repository lists phrases that Claude must never use in Task 5 (Report Assembly): "This section would include...", "Charts would be inserted here...", "See financial model for details..." and "For brevity, we'll summarize...". In each case the instruction is to do the real thing: write the section, insert the charts, extract and write the details, and write in full. The skill also forbids skipping sections to conserve tokens, creating abbreviated versions, and referencing external files instead of including their content. Searching the .docx for those four phrases gives him a first test.